**Is there a simple rule for turning a recent Claude API model name into its Amazon Bedrock equivalent, or must I memorize each one?**

One rule and one exception cover the Claude 4.6 generation and later. The rule: put `anthropic.` before the Claude API ID.

```text
claude-opus-4-8    ->  anthropic.claude-opus-4-8
claude-sonnet-5    ->  anthropic.claude-sonnet-5
claude-sonnet-4-6  ->  anthropic.claude-sonnet-4-6
claude-opus-4-6    ->  anthropic.claude-opus-4-6-v1
```

The last line is the exception. Claude Opus 4.6 also takes a `-v1` suffix and is the final Bedrock model ID to do so, because Anthropic dropped the suffix beginning with Claude Sonnet 4.6. These are base model IDs. On the `bedrock-runtime` endpoint you pass an inference profile ID instead, which is the base ID with a prefix such as `global.` or `us.`.